**What does `allowed_callers` mean on a Claude API tool?**

I'm new to this and keep seeing the field in tool definitions. What is a "caller", and what happens if I leave it off a web tool?

**Answer:** The field says how the tool may be invoked. `"direct"` means Claude calls it itself. A code execution value such as `"code_execution_20260120"` means it's called from inside a code execution container. You can allow either route or both.

When you omit the field on web search or web fetch, the default depends on the tool version. The `_20260209` versions default to the code execution caller only. Earlier versions, such as `web_search_20250305` and `web_fetch_20250910`, default to `["direct"]`.